**Workspace geo in Claude Platform data residency**

Claude Platform separates two geographic questions. Inference geo decides where a model runs for a given request. Workspace geo decides where data is stored at rest and where endpoint processing, such as image transcoding and code execution, takes place. The two settings are independent, and they have different lifecycles.

Workspace geo is chosen once, at the moment a workspace is created, and it can't be edited later. At present the choice has a single option, `"us"`. On the first-party Claude API, the value appears in the **Workspace geo** field of the Claude Console's creation form at `platform.claude.com/settings/workspaces/new`. That form opens from the **Create workspace** button on `platform.claude.com/settings/workspaces`. The administrator types a name, confirms the geo value, and clicks **Create workspace** to finish.

Two cloud platforms remove the choice altogether. On Claude Platform on AWS, workspace geo is not configurable, and Claude Managed Agents sessions there run with an effective workspace geo of `"us"`. On Claude Models on Google Cloud (Anthropic managed), it is also not configurable: all workspaces use `"us"`, and the Console omits the **Workspace geo** field.

The current limits of the feature are short enough to list in full. Workspace geo offers only `"us"`. Inference geo offers two values, `"us"` and `"global"`. Rate limits are shared across all geos, so traffic sent to either inference geo counts against the same limits.